# Upgrading a text-only streaming script to server-side fallback (Python SDK)

A script that only prints streamed text needs two changes to use server-side fallback, which retries a refused request on another model in the same API call. The feature is in beta on the Claude API and in beta on Claude Models on Google Cloud (Anthropic managed).

## Change one: the request

Call `client.beta.messages.create`. Keep `model`, `max_tokens` and `messages`, then add `fallbacks="default"` and put the beta header value `server-side-fallback-2026-07-01` in `betas`. With `stream=True`, the call returns events that a `for` loop can consume.

## Change two: the loop

```python
import anthropic

client = anthropic.Anthropic()

stream = client.beta.messages.create(
    model="claude-sonnet-5-6",
    max_tokens=1024,
    fallbacks="default",
    messages=[{"role": "user", "content": "Explain stack canaries."}],
    betas=["server-side-fallback-2026-07-01"],
    stream=True,
)

model = None
for event in stream:
    match event.type:
        case "message_start":
            model = event.message.model
        case "content_block_start":
            block = event.content_block
            if block.type == "fallback":
                model = block.to.model
        case "content_block_delta":
            delta = event.delta
            if delta.type == "text_delta":
                print(delta.text, end="", flush=True)
        case "message_delta":
            print(f"\n{model} {event.delta.stop_reason}")
```

The `content_block_delta` branch does the original job of printing `delta.text` for deltas of type `"text_delta"`. The other three branches report who answered and how the response ended. The `message_start` branch stores the first model, the `content_block_start` branch replaces it when a `fallback` block announces a new one, and the `message_delta` branch prints the final model beside the stop reason.

The handover check belongs in `content_block_start` for a specific reason. A `fallback` block never emits deltas. Its `from`, `to` and `trigger` fields all arrive in the start event, and `content_block_stop` comes immediately afterward, so a script that inspects only deltas prints the text without ever seeing that the model changed.